Before it authenticates or joins a meeting, the Windows Custom UI app in the partner-built Zoom plugin (Anthropic's knowledge-work-plugins repository) points the Zoom Meeting SDK at Zoom's web domain, picks English and turns logging on by default. Those three choices sit beside the `ENABLE_CUSTOMIZED_UI_FLAG` option, and they map to the `InitParam` fields `strWebDomain`, `emLanguageID` and `enableLogByDefault`:

```cpp
initParam.strWebDomain = L"https://zoom.us";
initParam.emLanguageID = LANGUAGE_English;
initParam.enableLogByDefault = true;
```